An ML engineer is wiring up automatic grading for an internal policy chatbot. His grading prompt asks for a reply in XML, and he wants generation to end where the XML block closes so that no extra commentary follows.

A stop sequence, a string at which generation stops, does this. The judge call in the Claude Cookbook guide "Retrieval augmented generation" uses the `anthropic` Python library and passes the closing tag:

```python
response = client.messages.create(
    model="claude-sonnet-5-5",
    max_tokens=1500,
    messages=[{"role": "user", "content": prompt}],
    stop_sequences=["</evaluation>"],
)
```

The model is Claude Sonnet 5.5, and `max_tokens` is 1500. The variable `prompt` is a single user message holding the question, the correct answer, the generated answer and the grading rules. It asks for a reply wrapped in `<evaluation>` tags, which is why `</evaluation>` is the stop sequence.